A developer of a novel-writing assistant keeps character notes that the agent reads and updates across sessions. After moving tool execution to the company's own containers, she wonders whether she has to build a file sync service for those notes.

Claude Managed Agents handles this through memory stores, and what differs by environment type is who puts the files in place. On a cloud environment, Anthropic mounts a live FUSE filesystem. On a self-hosted environment, the SDK worker downloads a working copy and syncs it. That worker is `EnvironmentWorker`, or its single-item method: `handle_item()` in Python, `handleItem()` in TypeScript, `HandleItem()` in Go.

Her notes are therefore a local copy under `/mnt/memory/`, reconciled after tool calls at most once per sync interval (default 15 s). The Python, TypeScript or Go SDK is required. The feature is unavailable on Claude Platform on AWS and Claude Models on Google Cloud (Anthropic managed).